Olu leads a small web team and reviews add-ons before anyone installs them in Claude Code. He asks three things of each one: how much context it will use, whether it is still maintained, and what it actually contains.

Three consecutive Claude Code releases put those answers into the `/plugin` screens. Version 2.1.143 added projected context cost to the marketplace browse pane, shown as per-turn and per-invocation token estimates. Version 2.1.144 made the browse and discover panes show when a plugin was last updated. Version 2.1.145 made the Discover and Browse screens list a plugin's commands, agents, skills, hooks and MCP/LSP servers before installation. On 2.1.145, Olu can type `/plugin`, look at a candidate, and check all three points without installing it.